Samuel edits a regional magazine whose staff use a chat tool and a planning board that he does not see among an add-on's listed connections. He wonders whether it is usable without them.

The README of Anthropic's productivity plugin, in the knowledge-work-plugins repository, recommends connecting communication and project management tools for the best experience. Without them, it says, tasks and memory are managed manually, so Samuel would keep his task list and the plugin's workplace memory current himself.

His next stop is the plugin's CONNECTORS.md file. It lists alternative tools in each category, such as chat, email and calendar, knowledge base, project tracker and office suite. The README also points to CONNECTORS.md for anyone who sees unfamiliar placeholders or needs to check which tools are connected.